A benchmark that compares OpenAI and Claude latency by parsing a processing-time header collects values from only one side. Responses from the Claude API's OpenAI SDK compatibility layer lack `openai-processing-ms`. A log line that records OpenAI's version header has the same gap, since the layer also omits `openai-version`. Header-parsing code should allow for both being absent when the OpenAI SDK targets Claude.